# `AgentDefinition.model` (Python Agent SDK)

`model` is an optional `AgentDefinition` field in the Python Agent SDK that overrides the model for one subagent. It takes a string, either an alias such as `"sonnet"`, `"opus"`, `"haiku"` or `"inherit"`, or a full model ID. If the field is left out, Claude Code picks the model following the subagent model order.

```python
from claude_agent_sdk import AgentDefinition

reviewer = AgentDefinition(
    description="Reviews code changes",
    prompt="You are a code reviewer. Report issues in the diff.",
    model="opus",
)
```